**Missing facts in a clinic first draft**

Case notes do not always contain everything that a document requires. When a first draft from Anthropic's Claude for Law School Clinics plugin needs a fact that the notes lack, guessing is ruled out. The gap is shown in the draft scaffold instead, and finding the actual information becomes the student's job. The label that identifies each such gap is `[FACT NEEDED: ...]`.